**Q: I'm new to Zoom Phone's API and went looking for a scope with "assign" in the name, for attaching an entity to a device. Nothing came up. What is it called?**

The resource name to search for is `device_extension`. In the Zoom plugin's granular OAuth scopes reference, kept in Anthropic's knowledge-work-plugins repository, the endpoint "Assign an entity to a device" uses the write action on that resource, and "Unassign an entity from the device" uses the delete action. Both are listed with an `:admin` and a `:master` suffix:

```
phone:write:device_extension:admin
phone:write:device_extension:master
phone:delete:device_extension:admin
phone:delete:device_extension:master
```

The first pair is for assigning and the second pair is for unassigning.